**Where do I put my files so Claude Cowork can draft SOX documentation?**

*First time doing this. I have notes, a template and some screenshots scattered around. How do I hand them over, and where do the results end up?*

Set up a working folder, meaning one folder on your machine that Claude both reads from and writes to. Drag in your walkthrough notes, the prior-year narrative, the risk and control matrix (RCM) template and the system screenshots, then give Claude access to that folder in the Claude desktop app. An Order-to-Cash folder might hold:

```
Controls / Order-to-Cash
walkthrough-notes-OTC.docx
RCM-template.xlsx
prior-year-narrative-OTC.pdf
system-screenshots/
```

Claude writes the finished narrative, matrix and flowchart back to that same folder.